**Support tickets the day after you turn on customer IDs**

A reseller enables attribution for one company, and reports arrive from chats that were already open: answers missing earlier reasoning, smaller token counts, and `404` responses on message threads. Nothing here calls for a rollback. On the Claude API, conversations begun without an ID see these effects when the company's ID first appears, because going from no ID to that ID is a switch. They are the anticipated result of starting to send a `passthrough` user profile ID, and the ID should keep going out.